On Monday morning, Priya learns that the latest release of her accounting firm's in-house add-on confuses staff. She wants everyone back on the previous release.

Update Plugin in the Claude API changes which stored version of an organization-owned Plugin is served to members, and rolling back to an earlier version is one use of it:

```
POST /v1/organizations/plugins/{plugin_id}
```

Priya should weigh one consequence before she sends it. The call pins the served version. After that, later uploads through this API are still stored, but they no longer change what members are served. Pinning cannot currently be undone, either through the API or in claude.ai. If her team's pipeline relies on each new upload going live by itself, that behavior ends for this Plugin once she rolls back.